**Keeping extra folders available in every Claude Code session**

A developer who types the same command each morning to give Claude read and edit access to shared code is repeating work that settings can hold:

```bash
claude --add-dir ../apps ../lib
```

For directories that should stay available from one Claude Code session to the next, the place to put them is the settings key `permissions.additionalDirectories`. The `--add-dir` flag suits a single launch, while the setting is the way to make those extra working directories persist.